**Can I hard-code a 3600-second cache for Claude OAuth access tokens and reset the refresh token's one-year clock at each refresh?**

Neither is right for Claude Platform OAuth (beta). One hour is the upper limit for an `access_token`, not a fixed duration. When a token response includes `expires_in`, use that number of seconds for your cache.

The `refresh_token` limit is up to 1 year, counted from the code exchange, the request where you traded the authorization code for tokens. Refreshing doesn't extend it. A connection whose code you exchanged in March doesn't gain time from a refresh in November. Read the remaining lifetime from `refresh_token_expires_in` whenever the response provides it, rather than computing it from the maximum.